Between shifts at a help desk, Renee is teaching herself to add an interactive form to a small Model Context Protocol (MCP) server. So far she has guessed at function signatures by reading other people's example code, and she is never sure whether a guess is right.

What she is building is an MCP App, and MCP Apps, the official extension for interactive user interfaces over MCP, has published learning material. Two guides exist: "MCP Apps overview" and "Build an MCP App". The API documentation is published separately at https://apps.extensions.modelcontextprotocol.io/. Renee can read the two guides to get oriented and start building, then keep apps.extensions.modelcontextprotocol.io open as her API reference while she writes code with the `@modelcontextprotocol/ext-apps` SDK.